**Am I right that KoalaFix's server only gets what Claude passes to it in a tool call? And what happens if someone tries to store an API key?**

That matches what KoalaFix states in its Claude marketplace listing: the server receives only what Claude sends in a tool call. KoalaFix is a hosted shared memory that a team's AI assistants connect to over MCP, and a tool call is the request Claude makes when it uses one of the connector's tools, such as `remember` or `save`. As for keys, the listing says the server refuses notes that look like secrets or keys, so a note of that kind is turned away.